**Strings or Symbols for batch status in the Ruby SDK?**

*Experienced Rubyist, first time with Claude's Message Batches. I wrote `if status == "ended"` and `when "succeeded"`, and neither branch ever fires even though the batch finished. What type am I actually getting?*

You're getting Symbols. In the Claude API Ruby SDK, both batch statuses and result types are Symbols, and a Symbol never equals a String, so a comparison with `"ended"` never matches. Write `:ended` instead:

```ruby
status = client.messages.batches.retrieve(batch.id).processing_status
status == "ended" # never matches
status == :ended  # correct
```

Your `case` branches need the same change. When handling `entry.result.type` from `results_streaming`, match on `:succeeded`, `:errored`, `:canceled` and `:expired`.